**When is a memory edit actually durable?**

*I've been treating a finished `edit` event as "saved". Is that right for a self-hosted Claude Managed Agents sandbox?*

It is saved to local disk only. In self-hosted sandboxes, where memory stores are in beta, the `write` and `edit` tools change the sandbox's copy of the memory. The store gets the change when the worker uploads it at its next sync. A worker built on the SDK's `EnvironmentWorker` also uploads when the session goes idle.

Until an upload happens, the edit can disappear in two ways. A worker that is killed rather than stopped runs no teardown, so unsynced edits are gone. The final sync at the end can take up to 60 seconds, and any change not uploaded by then is lost too.